# Reference card: what Claude Code sends, and what Claude Tag searches

Four items from the Claude Code 2.1.283 release (September 25, 2026) concern information that moves between systems. Each has its own control.

| Information | Destination or scope | Control |
|---|---|---|
| `x-claude-code-prompt-id` header | LLM gateway | `CLAUDE_CODE_GATEWAY_HINT_HEADERS=1` |
| MCP tool, WebFetch and WebSearch outputs | `tool.output` OpenTelemetry span event | `OTEL_LOG_TOOL_CONTENT=1` |
| Uncommitted changes to tracked files | May be uploaded by `/ultrareview` | Notice in the launch dialog |
| Slack search by Claude Tag | Public channels Claude was added to | "Channels Claude can search" |

**The header.** `x-claude-code-prompt-id` joined the gateway hint headers in this release. Its purpose is to let an LLM gateway group all the requests that serve one user prompt, and you opt in with the environment variable.

**The span event.** Outputs from MCP tools, WebFetch and WebSearch were added to `tool.output`. They are included when `OTEL_LOG_TOOL_CONTENT=1` is set.

```bash
export CLAUDE_CODE_GATEWAY_HINT_HEADERS=1
export OTEL_LOG_TOOL_CONTENT=1
```

**The review.** The `/ultrareview` launch dialog was changed to state that reviewing a local branch may upload uncommitted changes to tracked files. Read it before launching a review while edits are still uncommitted.

**The search.** Claude Tag gained the "Channels Claude can search" admin setting. It confines Claude's Slack search to the public channels it has been added to. An admin chooses the level at which it applies: organization, workspace or channel.